**Why pull requests to the community Claude plugin repository get closed**

A developer who opens a pull request directly against anthropics/claude-plugins-community will see it closed automatically. The reason is that every change to this read-only and now deprecated mirror comes from Anthropic's internal review pipeline rather than from direct edits. For someone who wants to submit a community plugin, the route its README names is clau.de/plugin-directory-submission.